Say a team wants every production deployment approved separately, even if the user tells the agent to proceed. With Claude Opus 5.6, that requirement belongs in the system prompt as an explicit rule, and because a prompt is not a guarantee, the application should enforce it too. The rule matters because a user who understands the risk and says to continue is otherwise enough, except when stakes are very high. That permission comes from Anthropic's check-in-reducing text, a system prompt addition for agents that pause too often.